**Why text is the unit of recovery in a Claude stream**

A response from the Claude Messages API is a list of content blocks, and a single message can mix `text`, `tool_use` and `thinking` blocks. With streaming turned on, these blocks arrive in pieces as server-sent events. Thinking output, for example, is carried by two delta event types, `thinking_delta` and `signature_delta`. A network problem, a timeout or another error can therefore cut the message off in the middle of any block type.

The block types are not equally salvageable. Half of a `thinking` block cannot be recovered, and neither can half of a `tool_use` block. Only text can be picked up again, so the place to resume is the most recent text block. Suppose a message delivers a full paragraph of text, starts a `tool_use` block, and loses its connection partway through the tool input. The incomplete tool call is lost, and recovery starts from the paragraph.

The recovery method, capture-and-resume, has three stages. The application saves everything that arrived successfully before the error, sends a continuation request, and then streams the remainder from the point of interruption. The first and third stages are the same across model generations, and only the continuation request differs. Claude 4.5 and earlier models take the partial response as the beginning of a new assistant message. Claude 4.6 and later models take it inside a user message, together with an instruction to continue.

Requests that use structured outputs or strict tools fall outside this method. Their partial output is discarded and the request is sent again.